Nadia has built five Claude Code plugins for her design agency. Each time she fixes one, she zips the folder and posts it in chat, and half the team keeps running last month's copy.

What she needs is to host a Claude Code plugin marketplace. A marketplace is described by a catalog file, `marketplace.json`, which lists its plugins. Hosting means placing that catalog somewhere other people can reach, so that they can add it with `/plugin marketplace add`, install the plugins it lists, and continue to receive her changes after she pushes them.

She has four places to choose from: GitHub, another git host, a hosted `marketplace.json` URL, or a directory on a shared filesystem. After picking one, she sends colleagues the add command for that host and tells them what their machines need.